A trust domain in Idira Secure Workload Access that issues JWT-SVIDs (SPIFFE identity tokens) valid for more than `3600` seconds runs into Anthropic's default limit when a workload exchanges one for Claude API access. You can shorten the tokens by reducing `jwt.token_ttl` on the trust domain, or allow longer ones by increasing the maximum lifetime of the federation issuer in the Claude Console. Workload Identity Federation names this failure `jwt_lifetime_too_long`.